A digital agency builds a Claude-powered chatbot for each of its retail clients. Whenever a contract starts or ends, a lead developer spends an afternoon in the Claude Console sorting out who belongs, which project areas exist and which keys are in use. She would like her onboarding tool to handle it.

The Admin API is the match, because it manages three things in a Claude Console organization from code: members, workspaces and Developer API keys. A workspace is a division of the organization in which requests to Claude run; one that the agency adds can have its own members and its own spend and rate limits. Developer API keys are the keys that call Claude in one workspace or several.

Her tool needs an admin credential before it calls the Admin API. A Console Admin API key manages the whole organization, and only admins create one.